Organization setup for Enterprise Frontier Safeguards (EFS) is a one-time job for a company that serves Claude to its customers. It covers the terms, the bucket, and the workspaces, and the "Set up your organization" guide describes it. EFS is currently a beta offering, provided under the company's agreement with Anthropic, such as the Commercial Terms of Service and the Service Specific Terms.